**Standard Webhooks libraries and organization events**

A Standard Webhooks library, any one of them, can verify deliveries from organization webhooks (Claude API, beta), since Anthropic follows the Standard Webhooks specification when it sends events about your organization. Give the library your endpoint's signing secret and verify the signature before trusting the event. Three headers come with every delivery:

```
webhook-id
webhook-timestamp
webhook-signature
```